File creation and code execution are unavailable in one kind of conversation for people who have the new Claude experience. If such a user finds that Claude can't create a file or run code, and the interface shows a black border with a label in the upper left corner, the reason is that the conversation is an incognito chat, Claude's temporary chat type that stays out of history and memory.